**Why not have the eval runner talk to the Claude API directly? I found the prompt and the model ID in the repo, and it would be about ten lines.**

Those ten lines would measure a different program from the one you ship. A Claude-powered app does work between the moment an input arrives and the moment Claude is called: it assembles context, wires up tools, retries failed requests, and runs whatever other code sits on that path. A request rebuilt by hand from the system prompt and model string skips all of it, so a bug in your context assembly or retry logic could never show up in the scores. The eval has to exercise that code. Send each input through the app itself, for example by calling its real entry point.